No schema appears among the parameters of the C# request below, yet Claude's reply is a structured output, JSON shaped by a schema. `MessageCreateParams` sets only `Model`, `MaxTokens` and `Messages`. The schema is derived and transformed by the Claude C# SDK from the `ContactInfo` record (a plain class works too), which reaches it as the type argument of the generic `client.Messages.Create<T>()`.

```csharp
using Anthropic;
using Anthropic.Models.Messages;
using Anthropic.Services;

var client = new AnthropicClient();
var response = await client.Messages.Create<ContactInfo>(new MessageCreateParams
{
    Model = Model.ClaudeOpus5_6,
    MaxTokens = 1024,
    Messages = [new UserMessageParam { Content = "Ana Ruiz does not need a demo." }],
});

public record ContactInfo
{
    public string Name { get; set; } = "";
    public bool DemoRequested { get; set; }
}
```